Before trusting an AI-built profile of an acquisition candidate, a corporate development manager wants to know what data gets gathered and in what order. The Investment Banking / M&A reference of S&P Global's tear-sheet skill (in the GitHub repository anthropics/financial-services) lays out a plan of six queries:

1. Profile and identification
2. Segments and financials
3. Valuation and comps (comparable companies)
4. The company's own M&A activity over the last 5 years
5. Comparable transactions, data permitting
6. Relationships and ownership

Each query feeds named parts of the tear sheet; the first, for example, supplies the header and the Business Overview. The six are a starting point rather than a fixed script. The reference tells Claude to begin with them and, if results come back incomplete, to break the queries apart and follow up.